The gcloud CLI, Google Cloud's command-line tool, is a prerequisite for local development with Claude Models on Google Cloud (Google managed), the Claude offering that Google operates in Agent Platform. It has to be installed for that kind of work. It also provides the credential commands: `gcloud auth application-default login`, which may be needed to set up credentials for the Anthropic SDK, and `gcloud auth print-access-token`, which yields a token for cURL after `gcloud auth login` or `gcloud init`.